**Which platforms give me Skills in both the Messages API and Managed Agents?**

*Half of our product makes direct Messages API calls and the other half uses Managed Agents. I want Skills on both sides and haven't chosen a hosting platform yet.*

Three platforms cover both: the Claude API, Claude Platform on AWS, and Claude Models on Google Cloud (Anthropic managed). On each of them, Agent Skills have the status Available in the Messages API and in Managed Agents, for all models. The setup differs by API. A Messages API request lists each Skill's `type` and `skill_id` in `container.skills` and includes the code execution tool. Managed Agents uses the agent's `skills` array or a GitHub repository mounted on the session. For Microsoft Foundry, Skills are listed for the Messages API only, on deployments hosted on Anthropic.